`capabilities.server_tools` is one of the nested objects in the example response of the Claude Models API's Get a Model endpoint (`GET /v1/models/{model_id}`). Along with an overall `supported` flag, it contains two entries, `code_execution` and `web_search`, and each entry reports its own `supported` flag.

```json
"server_tools": {
  "code_execution": {
    "supported": true
  },
  "supported": true,
  "web_search": {
    "supported": true
  }
}
```